**Q: I'm writing a report off Claude Desktop's migration status file. What values should I expect in the lists of unfinished or partly migrated items?**

Both lists hold Claude's names for migration steps. In `history-import-status.json`, which Claude Desktop 4.16336.0 and later write while migrating from a cloud provider to Claude Enterprise, `pending` lists the steps that haven't run yet, and `gaps` lists the steps that found something but couldn't migrate all of it.

Step names include `sessions`, `projects`, `scheduledTasks`, `memory`, `skills`, `plugins`, and `extensions`. Note the capital T in `scheduledTasks`. Those seven are examples, not the full set: `marketplaces` can appear in `pending` too, and Anthropic can turn on a new step later. Write your report so that it handles step names it hasn't seen.